In a documentary fact-sheet builder, several agents share one job, and the archive-digging one tends to eat most of the money. The developer searches for a way to limit that agent alone.

Managed Agents multiagent sessions (beta) have no such control. The agents' work runs in threads, and there are no per-thread caps: a single session budget, the hard dollar cap set at creation, is shared across all threads. Each thread's consumption is priced at the model that serves that thread, so threads on different models draw on the cap at their own list rates.

The developer sizes `max_list_cost` for the whole job. To see where the money goes, he can retrieve a thread and read `list_cost` on its own `usage`. Those per-thread figures are rounded independently and exclude the session's running-time cost, and the budget is enforced against the session figure.